**Q: Why bother with separate index classes plus a wrapper? One big search class seems simpler to me.**

The modular design keeps each search implementation focused and testable. In the Python RAG (retrieval-augmented generation) pipeline from Claude Academy's Building with the Claude API course, `VectorIndex` handles semantic search with embeddings, `BM25Index` handles lexical search with BM25, and each exposes `add_document()` and `search()` methods. Each class has one search method to get right.

Combining them is the job of the `Retriever` class, which sends a query to each index and merges the ranked results with reciprocal rank fusion. That split gives the final system a clean way to combine the strengths of the different search methods while their implementations stay separate.